A training coordinator clicks **Import…** on the **Import & export** page in Claude Desktop's **Settings** to fetch her old browser chats. The dialog offers two rows, and she is unsure which to pick.

She is seeing **Choose where to import from**. Claude Desktop 6.6395.0 or later opens the import dialog on this step in Claude for Government organizations that also allow export and import between computers. The two rows serve different jobs:

- **From the web** is the import from Claude for Government Web, the web app. Its button is **Sign in to Claude for Government Web**.
- **From another computer** is for a zip file, used when moving Claude Desktop data between computers. Its button is **Choose file**.

Her conversations are in the web app, so she uses the **From the web** row.